Two groups of tools are registered together on a Claude Managed Agents (beta) self-hosted sandbox worker that fronts a Model Context Protocol (MCP) server: the built-in toolset and the server's tools after conversion. Each SDK provides one function for each group.

| SDK | Built-in toolset | MCP conversion |
| --- | --- | --- |
| Go | `agenttoolset.BetaAgentToolset20260401()` | `mcp.NewBetaTools()` |
| TypeScript | `betaAgentToolset20260401()` | `mcpTools()` |
| Python | `beta_agent_toolset_20260401()` | `async_mcp_tool()` |